"Come up with starting use cases for AI", a lesson of AI Fluency for Scientists (beta) on Claude Academy, ends with a short summary written by the learner. After reading Claude's advice, learners put their own answer into two lines: what they want AI to help with, and what they will keep. The lines are saved in the lesson and are used later to choose experiments. Learners should also keep a copy in case they sign out or change browsers.